Months of prompt tuning tie a hotel guest-messaging product to `claude-sonnet-4-6` and `claude-haiku-4-5-20251001`. A hotel chain now wants to choose who holds its safety data, and the developers worry this forces a move to version 5 models.

It doesn't. Enterprise Frontier Safeguards (EFS), which stores safety data in a bucket held by the platform or the customer, supports both of those models. Six version 4 models are supported for offering EFS to customers:

- `claude-opus-4-5-20251101`
- `claude-opus-4-6`
- `claude-opus-4-7`
- `claude-opus-4-8`
- `claude-sonnet-4-6`
- `claude-haiku-4-5-20251001`

Only two IDs on this list end in a date: the Opus 4.5 and Haiku 4.5 entries. Model support is one condition among several. Offering EFS to customers is in beta, the messaging vendor needs Anthropic's approval, and EFS is for eligible customers.